A small company sells a web-based slide editor, and its lead engineer dreads rebuilding the whole editor so that customers can use it inside Claude. She would rather show the site that already exists.

Embedded websites are the MCP App capability for this. An MCP App is interactive UI that an MCP server renders inside a Claude conversation, and with embedded websites the app loads the developer's own website, such as a product's editor or dashboard, in an `<iframe>`.

The engineer should plan around three conditions. The connector must be backed by a remote server. In custom connectors, embedded websites aren't available in every organization, so she checks her organization's access before building. For a directory connector, embedded websites are available only under a Verified listing.